For a seminar on startup strategy, a business school student has to pick a company that began with one strong bet about the future, then state that bet in a founder's own words and date it.

He picks Cursor, the AI coding platform. Co-founder Michael Truell told Anthropic in a Q&A when the work began and what belief lay behind it: "We started working on Cursor at the end of 2022, and the premise was that eventually all of software was going to flow through models." That sentence gives the student a date, the end of 2022, and a thesis he can quote exactly. Truell added that the team was "very scrappy" back then. The word "eventually" matters for the essay, since the premise was a prediction about where software development was heading.